A clean worker stop in self-hosted Claude Managed Agents (beta) has two parts. First, confirm that SIGTERM and SIGINT actually cancel the worker; the `ant` CLI does this itself, while an SDK worker needs your code to do it. Second, send SIGTERM and delay any hard kill until the worker has had time to end an in-flight tool call and upload changed files to a memory store.